### All I logged was `err.Error()`

**Question.** Production failed last night, and our Go code only wrote `err.Error()` to the log. Anthropic support will want a request ID. Did we lose it?

**Answer.** Check the log line first. When the Claude API returns an error status, the text that the Anthropic Go SDK produces for `err.Error()` includes the status code and any request ID, so the value may already be there.

For future incidents, you can record the ID as a separate value. `*anthropic.Error`, the SDK's type for non-success API responses, has a `RequestID` field that is filled from the response headers and is useful when troubleshooting with Anthropic support:

```go
var apierr *anthropic.Error
if errors.As(err, &apierr) {
	println("Request ID:", apierr.RequestID)
}
```